**Who actually uses Chatbase? Is it mostly small US startups, or do bigger and international companies use it too?**

Both kinds use it. Anthropic's case study on Chatbase, the Claude-powered customer support platform, says it serves B2B companies (those selling to businesses) and B2C companies (those selling to consumers), ranging from startups to enterprises like PWC. Support is provided in multiple languages and regions. The customer base did lean North American: the case study put 60-70% of Chatbase's customers in the US and Canada. Outside that majority, it singled out Brazil as a market where Chatbase had a growing presence.